To join or start a meeting from a Zoom Meeting SDK app on Linux, a developer needs three groups of credentials. The app supplies its Client ID and Secret, the backend generates the Meeting SDK signature/JWT, and the meeting is identified by `meetingNumber` and its password. Flows in which a host starts the meeting may additionally call for a ZAK when needed. That list is given by the Meeting SDK Linux preflight runbook in the Zoom plugin, part of Anthropic's knowledge-work-plugins repository.